**Switched to `claude-sonnet-5`, now getting a 400. My thinking config hasn't changed. Why?**

If your Claude API request sets a manual thinking budget, that is the cause. This form, called manual extended thinking, is removed on Claude Sonnet 5:

```
thinking: {type: "enabled", budget_tokens: N}
```

On Claude Sonnet 4.6 the setting was only deprecated. Claude Sonnet 5 completes the removal and answers such a request with a 400 error. Delete the manual configuration from your request. You don't lose thinking by doing so, because adaptive thinking is on by default on Claude Sonnet 5 and needs no opt-in.